**Using the Anthropic Python SDK: if all I do with Claude's tool fragments is print them, who puts the full input together?**

The SDK's accumulator helper does. Reacting to `partial_json` fragments and assembling them are separate concerns, so your loop can print while the SDK builds the input. Given a `client` and a `tools` list:

```python
with client.messages.stream(
    model="claude-opus-5-6",
    max_tokens=65536,
    tools=tools,
    messages=[{"role": "user", "content": "Write a poem to poem.txt"}],
) as stream:
    for event in stream:
        if event.type == "input_json":
            print(event.partial_json, end="", flush=True)
    final_message = stream.get_final_message()

for block in final_message.content:
    if block.type == "tool_use":
        print(block.input)
```

Manual accumulation, meaning concatenating the fragments yourself and parsing when the block stops, is for two situations: your SDK offers no such helper, or you want full control over how the input is assembled.